**Why timing from the last response overstates Claude's cache window**

Counting a full five minutes from the moment a Claude API reply finishes gives too generous an estimate of how long a cached prefix remains reusable. Part of the allowance was already consumed while the reply was being generated. Prompt caching measures an entry's lifetime, its TTL, from when the writing or reading request started. Subtracting the generation time from the lifetime yields the period that is really left for the next request.